**Tracing a missed daily renewal**

Something stopped your Claude Enterprise MCP tunnel's server certificate from renewing, either on its daily run or when you ran it by hand, and that cause has to be corrected. With Docker Compose, inspect the renewal schedule. With Helm there are two places to look: the logs left by the renewal CronJob's failed Jobs, and the egress policy rule named `cert-renew`.